Suppose a self-hosted Claude Managed Agents server is deployed on Kubernetes and every dynamic workflow run (beta) in one session has to end, with no way to resume them later. Check the server values file first: `earlierNames: true` means that the earlier object names replace the ones shown here. Then call `cma-server sched` through `kubectl`:

```bash
kubectl -n cma-server exec deployment/cma-server -- /usr/local/bin/cma-server sched -config /etc/cma-server/config.yaml end-run <session-id> --all
```

With `runs` as the ending, the same command lists open runs and their IDs. With `end-run <session-id> <run-id>`, it ends just one.